**Q: I'm going to delete my Claude account and start fresh. I signed up for a few apps with "Continue with Claude." Can I just sign back in with the new account?**

Don't count on it. A new Claude account gets a new ID, so an app may see you as a brand-new user. For apps you joined through Sign in with Claude (beta), your Claude account may also be the only way in.

Before deleting, open each app and add a second login, such as a password.

Deleting your Claude account doesn't close those app accounts. They stay open, and you shouldn't rely on Anthropic to notify the apps that your Claude account is gone.